**I was skimming the Code w/ Claude 2026 Tokyo agenda and saw a talk called "Code for loved ones." I'm guessing it was some company's team pitching a commercial translation product?**

No, the subject was one person's project. The event's description of the session says it is about how a solo builder used Claude to create an app for himself and his girlfriend. The app had two purposes: letting the couple bypass language barriers, and helping them learn each other's languages. The full title points the same way: "Code for loved ones: Building customized software to bypass language barriers with my girlfriend." Siyuan Yan (Matt) of Kyushu University was the listed speaker, on the Builder stage.